The OpenAI-compatible API endpoint is a compatibility layer that Anthropic launched on February 27, 2025. It let developers test Claude models in OpenAI integrations they already had. Three values needed changing: the base URL, the model name and the API key. At launch the layer supported core chat completions functionality.